Tracking how perspectives shift over time is the reason Anthropic may look at a repeat participant's answers from several studies side by side. This joint analysis can happen to anyone who takes part in two or more studies run through Anthropic Interviewer, the survey tool on Anthropic's consumer Claude products. It is among the terms covering sessions finished on September 29, 2026 or later.